**My MCP client has to talk to both new servers and old ones that need a handshake. I was going to treat any 400 as "old server". Is that safe?**

No, a `400` is ambiguous. Under the Model Context Protocol (MCP) Streamable HTTP transport, revision 2026-07-28, a client supporting both modern versions (which send metadata with each request) and a legacy version requiring an `initialize` handshake MAY detect the server's era by attempting a modern request first.

If that attempt returns `400 Bad Request`, the client SHOULD inspect the response body before falling back. Modern servers also use `400` for `UnsupportedProtocolVersionError`, for `MissingRequiredClientCapabilityError`, and for header-validation failures. Falling back on the status alone would misclassify a modern server that was simply rejecting that particular request.